**Q: I assumed Claude Startups was brand new in October 2026. Is that when Anthropic launched it?**

No, October 6, 2026 was the date of an expansion, not the launch. Anthropic had started Claude Startups, its program for founders building companies on Claude, earlier in 2026. By the time of the October announcement, members had already received Claude credits and tools, connection to a community of builders, and access to ecosystem news and product features. Anthropic said that many fast-growing AI-native companies had joined the program during that first phase, and it described the October expansion as a next phase in which it was opening the program to more companies.